The `MyDelegate` class in the Windows Video SDK live transcription example of the partner-built Zoom plugin (anthropics/knowledge-work-plugins) overrides four transcription callbacks. Each override forwards its arguments to `m_transcription`, an instance of the example's `TranscriptionManager` class. Status changes go to `OnStatusChanged`, caption messages to `OnMessageReceived`, original-language messages to `OnOriginalLanguageReceived`, and errors to `OnError`.

```cpp
void onLiveTranscriptionStatus(ZoomVideoSDKLiveTranscriptionStatus status) override {
    m_transcription->OnStatusChanged(status);
}

void onLiveTranscriptionMsgInfoReceived(ILiveTranscriptionMessageInfo* info) override {
    m_transcription->OnMessageReceived(info);
}

void onOriginalLanguageMsgReceived(ILiveTranscriptionMessageInfo* info) override {
    m_transcription->OnOriginalLanguageReceived(info);
}

void onLiveTranscriptionMsgError(ILiveTranscriptionLanguage* spoken,
                                  ILiveTranscriptionLanguage* transcript) override {
    m_transcription->OnError(spoken, transcript);
}
```